**About 100K+ tokens, or a 200-token script and a 15-token summary**

Around 100K+ tokens pass through the model when it receives every intermediate tool result, according to an illustrative comparison in Model Context Protocol (MCP) client guidance. The alternative shown there involves a script of about 200 tokens going to a sandbox, the sandbox running the tool calls, and a summary of about 15 tokens coming back. The large figure belongs to direct tool calling, and the two small ones belong to programmatic tool calling, sometimes called "code mode".